Keeping Claude out of unapproved Slack channels is a one-time job shared between an organization owner and a user of the beta Claude Tag API (Claude Enterprise only). Once approved channels have Claude on, the owner lifts read-only mode if it's active, switches off the default on the **Slack** page of Claude Tag settings in claude.ai, then turns read-only mode on to stop manual enabling. An audit of all channels and workspaces follows, clearing any stored `enabled` value of `true` from workspaces and unapproved channels. The default in question is labeled **Enable Claude Tag in Slack**.